`IZoomVideoSDKVirtualAudioMic` is the virtual microphone interface of the Zoom Video SDK for Windows. Its four callbacks are `onMicInitialize`, which hands over an `IZoomVideoSDKAudioSender*`, along with `onMicStartSend`, `onMicStopSend` and `onMicUninitialized`. The sender's `Send` method transmits audio from a data buffer, its length and a sample rate, and returns a `ZoomVideoSDKErrors` value. Both classes are listed in the partner-built Zoom plugin's Windows reference (anthropics/knowledge-work-plugins).

```cpp
class IZoomVideoSDKVirtualAudioMic {
public:
    virtual void onMicInitialize(IZoomVideoSDKAudioSender* sender) = 0;
    virtual void onMicStartSend() = 0;
    virtual void onMicStopSend() = 0;
    virtual void onMicUninitialized() = 0;
};

class IZoomVideoSDKAudioSender {
public:
    virtual ZoomVideoSDKErrors Send(char* data,
                                   unsigned int dataLength,
                                   int sampleRate) = 0;
};
```